**Tracking and stopping Claude Tag DMs from members with no connected account**

Claude Tag (Claude in Slack, Team and Enterprise plans) lets workspace members without a connected Claude account, Slack guests excepted, send one-to-one DMs on the organization's balance for a limited time. This usage counts toward the organization-wide spend limit but doesn't show in the per-channel breakdown. Any of three actions stops these DMs: turning off Allow direct messages, limiting Who can tag Claude to the organization, or switching Claude Tag off for the workspace.